Once Claude has fixed a bug or changed a screen in your iOS app, follow up by asking it to verify the change. For requests that are about how the app looks from the outset, like "does the new screen look right?", Claude gets a simulator running first and only then starts working. Both habits apply to Claude Code Desktop on macOS, where the running app is displayed in the iOS Simulator pane (public beta).